Webhook events about Zoom Realtime Media Streams (RTMS) arrive at a server's own route and have to be handed on to the stream manager. The RTMS quickstart in the Zoom plugin for Claude does this with one call inside the `/webhook` handler:

```javascript
const { event, payload } = req.body;
RTMSManager.handleEvent(event, payload);
```

Two other calls prepare and launch the manager. Configuration happens in `await RTMSManager.init(...)`, which takes `credentials.meeting` (`clientId`, `clientSecret`, `secretToken`), `mediaTypes` and `logging: 'info'`. Launching is done with `await RTMSManager.start()`.